A code review at a company making a tabletop campaign manager turns up four hand-written mapping functions. Each reshapes something from the game's Model Context Protocol (MCP) server so that Claude can accept it: dice and lookup actions, saved scene openers, rulebook pages and map data.

The Anthropic TypeScript SDK ships converters from MCP types to Claude API types that remove this boilerplate. All four come from one module on the SDK's beta helper path:

```typescript
import {
  mcpTools,
  mcpMessages,
  mcpResourceToContent,
  mcpResourceToFile
} from "@anthropic-ai/sdk/helpers/beta/mcp";
```

The dice and lookup actions are tools, so they go through `mcpTools`. Scene openers are prompt messages, handled by `mcpMessages`. A rulebook page placed inside a message uses `mcpResourceToContent`, and map data uploaded as a file uses `mcpResourceToFile`. Both `mcpMessages()` and `mcpResourceToContent()` throw `UnsupportedMCPValueError` on values that the Claude API doesn't support, while `mcpResourceToFile()` takes any MIME type.